During a cleanup of her company's AWS account, platform administrator Hannah finds an agent on Amazon Bedrock that nobody remembers making. She has been asking around in team channels without success.

She can retrieve the agent with the Get Agent (Amazon Bedrock) endpoint of the Claude API beta, `GET /anthropic/v1/agents/{agent_id}`, and read `created_by`, which identifies the creator of the Managed Agents agent. In the example response, the creator is an AWS IAM role:

```json
"created_by": {
  "arn": "arn:aws:iam::111122223333:role/ExampleRole",
  "role_id": "AROAEXAMPLEID",
  "type": "role_actor"
}
```

The `type` is `role_actor`, `arn` holds the role's Amazon Resource Name, and `role_id` holds the role's ID. Hannah takes care not to confuse this field with `execution_identity`, which in the same example names a different role, `ExampleAgentRole`.